A language-learning app has a lesson-writing agent that keeps notes on which exercises it has already produced and reads them on later runs. The app uses Claude Platform on AWS. An engineer proposes moving the agent's command execution to the company's own build machines.

Those notes live in a memory store of Claude Managed Agents (beta), mounted by Anthropic at `/mnt/memory/` in a cloud environment. The proposal amounts to a self-hosted sandbox, where a worker program that the company runs executes the tool calls. On Claude Platform on AWS and on Claude Models on Google Cloud (Anthropic managed), memory stores are usable only by sessions in a cloud environment, so the store would not carry over. To keep the notes on this platform, the agent's sessions must stay in a cloud environment. On the Claude API, the store does carry over: the worker downloads it to `/mnt/memory/` and syncs it.